**Many batch requests share the same long prompt opening**

*I've got thousands of Claude requests that all begin with identical instructions and differ only at the end. They're already going through the Message Batches API. Is there anything else I can layer on to cut costs?*

Yes, use prompt caching. It caches a prompt prefix, meaning the opening portion of a prompt, and it works together with batch processing. Caching a prefix shared across the requests in a batch reduces cost and latency, and your identical instructions are that kind of shared prefix.

Plan for one limitation. Batch requests are asynchronous and can be processed concurrently and in any order, so cache hits in the Message Batches API are best-effort. Don't budget as though every request will hit the cache.